Suppose an agent's system prompt needs changing in a Java project built on Claude Managed Agents (beta). Under the recommended split, that update is made in the version-controlled agent file and synced by the `ant` CLI, because creating and updating agents and environments is the CLI's job. The Java code sticks to its own task: opening sessions against the agent ID it has stored. The CLI's share is called the control plane, and the application's share is called the data plane.